**Finding sessions stuck in a self-hosted environment**

Sessions that sit in a queue with no runner connected, or that are waiting for another attempt after failing to start, became easier for an admin to spot in Claude Code on the web on December 15, 2026. Version 2.1.348 called out both cases. The place where they were flagged is the admin details of the self-hosted environment.